**Q: What is Scribe MCP? I saw the name while browsing add-ons for Claude.**

Scribe MCP is a listing in the Claude marketplace, found at claude.com/marketplace/plugins/scribemcp, that connects Claude to Scribe. Its one-line summary reads: "Connect work optimization insights, mapped workflows, and Scribe guides". Those are the three kinds of Scribe content that it brings to Claude, and the listing describes the underlying material as a structured record of how a team's work actually gets done. The page has an "Add to Claude" button and names 11 tools, such as `search_documents` and `list_teams`. Scribe MCP is available to Scribe customers on Optimize, or on Capture (Enterprise Grid / Global).